A typo inside `thinking.block_binding` does not survive a run of the preserved-thinking migration probe, the tool that resends captured Claude Messages API requests to measure reasoning lost to history edits. The probe strips each key it does not expect in that beta object (header `thinking-binding-controls-2026-08-01`) and reports the removed key by name. Seeing such a report is a cue to correct the spelling to `prefix_mismatch_behavior`, with the value `"error"` or `"drop_block"`.